# Decision Guide: Which Zoom Plugin Skills Does a Meeting Bot Need?

The partner-built Zoom plugin for Claude, published in anthropics/knowledge-work-plugins, splits bot work across several skills. These questions follow the rules in its `meeting-sdk/linux` skill, which covers the Zoom Meeting SDK for Linux.

**Does the requirement fit `meeting-sdk/linux`?** It fits when a visible bot joins a real Zoom meeting, when the bot records raw media itself, or when the bot triggers a Zoom-managed cloud-recording workflow after it has joined. In the skill chain it is the primary skill, responsible for the visible participant, the join flow and raw recording control.

**Is the request for a bot that automatically joins a meeting and records it?** The skill's routing rule tells Claude to begin with `meeting-sdk-bot.md`. That file describes a resilient bot with retry logic and covers raw recording orchestration and the handoff to cloud recording.

**Who should hold the media?** Choose raw recording when the bot must own the PCM audio and YUV video or feed an AI pipeline directly. Choose cloud recording plus webhooks when the goal is Zoom-managed MP4, M4A or transcript assets after the meeting.

**Must the bot call Zoom's REST API?** Add `zoom-rest-api` if the bot has to fetch OBF or ZAK tokens (the tokens used for external meetings), schedule meetings, or enable account-side recording settings.

**Are cloud recordings collected afterward?** Add `zoom-webhooks` when Zoom cloud recordings must be retrieved once the meeting has ended.

A bot that looks up its own OBF token, triggers cloud recording and collects the files later would therefore draw on all three skills.